Computer use is the Claude Code feature that lets Claude open apps and control your screen on macOS. It requires a supported plan. The feature is offered in two Claude Code platforms: the CLI, the terminal surface, and Desktop, which gives the same engine a graphical interface.